Dariela leads a small engineering team and has several idle servers in the office. Her developers start Claude Code sessions from the browser and from their phones, and she wonders whether that work could run on the hardware the team already owns.

Claude Code 2.1.224 added self-hosted environments for this purpose. The feature turns a user's own machines or containers into a place where Claude Code web, mobile and desktop sessions can run. The command that does it is:

```bash
claude self-hosted-runner
```

Self-hosted environments were added for Team and Enterprise plans, so Dariela should first confirm that her team is on one of them. If one of her servers runs Windows, a later change also applies: since 2.1.229, Windows startup requires an explicit `--base-dir`, because there is no default checkout directory on Windows.